**Where did `clearAt` and `outputConfig` go on PHP beta messages?**

*I pass `clearAt` to `BetaMessageParam::with()` for a user message and the value vanishes. Bug?*

That is the intended behavior in the PHP SDK for Claude API version `2026-10-21`. Beta messages now have a class per role, and `clearAt` and `outputConfig` exist on just one of them, `BetaSystemMessageParam`. When you call `BetaMessageParam::with()` for a user or assistant message, it drops both values. Set them on a beta system message only. The enum moved along with the field, so references to `BetaMessageParam\ClearAt` need to become `BetaSystemMessageParam\ClearAt`. The beta classes live in the `Anthropic\Beta\Messages` namespace.